**Error codes of List Message Batches**

`claude_code_key_creator_not_member` and `organization_on_hold` are two error codes that the Claude API's List Message Batches endpoint (`GET /v1/messages/batches`) can return. Both come with HTTP status 400. Each code appears as the value of `error.details.error_code` in the response body. These two are not the only possible failures, because this endpoint, like any method, can also return the Claude API's general HTTP errors.